**A help-desk agent answers one ticket, then the next**

Each ticket gets one reply, and the agent that reads the ticket should be the one that produces it. Adding a second agent to audit the reply, or several to vote on it, means paying more for every ticket. Claude Managed Agents (beta) treats support agents, tutoring solvers and document Q&A agents alike here: as one-question-at-a-time agents they have no roster of solvers, checkers, voters or auditors by default. An explicit request for a checker is the exception, and its per-answer cost should be stated.